After moving a museum's website to new addresses, its web coordinator notices dead links, a browser security warning on one exhibit page, and event pages that never show up in search.

The `/seo-audit` skill from Anthropic's marketing plugin (repository anthropics/knowledge-work-plugins) covers each of these in its technical checks. Under broken links, Claude looks for internal and external 404s and for redirect chains. Under HTTPS, it checks for a secure connection and for mixed content issues. Under indexation, it looks for pages that should be indexed but may not be, along with duplicate content risks.

The same checklist also covers Core Web Vitals signals, listed as LCP, FID/INP and CLS. These are judged from observable page behavior, so they are indicators. The coordinator runs `/seo-audit` on the museum's domain with the technical SEO check audit type.